**Memory store for Claude Managed Agents**

A Memory store, given to an agent in Claude Managed Agents, lets that agent learn its users' preferences and remember them across multiple interactions. The Claude Cookbook shows how in "Build agents that remember your users", a recipe by Gagan Bhat dated April 2026 and tagged Claude Managed Agents and Tools.